A conversation that is saved and resent later should show what happened to each slow call. On exit, an async tools loop on the Claude Messages API therefore gathers finished results and writes a `"status": "failed"` result for each call still running, such as "This tool call was stopped before it finished. Its outcome is unknown." It halts the background work and records these results in `messages` without contacting the API. In Python, this cleanup belongs in a `finally` block, where these lines do the stopping:

```python
stop.set()  # a threading.Event that the work checks
executor.shutdown(wait=False, cancel_futures=True)  # a ThreadPoolExecutor
```